`context_management`, passed to `client.beta.messages.tool_runner()` together with `betas`, is how the `anthropic` Python SDK 1.x expresses what `compaction_control` configured in 0.x. The old `context_token_threshold` is carried over as the trigger's `value`. A threshold under 50,000, the API minimum, is raised to 50,000.

```python
# 0.x
runner = client.beta.messages.tool_runner(..., compaction_control={"enabled": True, "context_token_threshold": 100_000})

# 1.x
runner = client.beta.messages.tool_runner(
    ...,
    betas=["compact-2026-01-12"],
    context_management={"edits": [{"type": "compact_20260112", "trigger": {"type": "input_tokens", "value": 100_000}}]},
)
```